A developer at a publishing house is writing type definitions for his client of the beta Compliance API on the Claude platform. His editors want to be able to flip a view between "start from the earliest" and "start from the latest", and he needs to know which values stand for those two choices.

The type he is looking for is `BetaComplianceReviewOrder`, part of the API's Review group. It is a sort direction with exactly two possible values:

```
BetaComplianceReviewOrder = "asc" or "desc"
```

The value `"asc"` means oldest first, and `"desc"` means newest first. His "start from the earliest" option therefore maps to `"asc"` and his "start from the latest" option maps to `"desc"`. The lists of review cases and review notices in the same API come back newest first by default, which is the order that `"desc"` describes.